**Q: So when a PM asks about adding an LLM to a feature, `is-this-a-problem` hands it off to the AI governance side instead of deciding itself, correct?**

Correct. This skill in the product-legal plugin of Anthropic's anthropics/claude-for-legal repository flags questions about using an AI vendor or LLM, or about adding AI to a feature, and routes them here:

```
/ai-governance-legal:use-case-triage
```

Its reasons are that vendor AI terms may permit training on inputs, and that the use case may be new to the registry or may need an AIA, the skill's abbreviation for a step to confirm as done before the feature ships. For a vendor question, the catch questions are whether there is an AI addendum and what data goes into the model. For adding AI to a feature, Claude is to ask whether the AI is assistive or automated and who it acts on.